**Why the domain export precedes the proxy config**

The shell fills in the tunnel's domain at the moment the proxy config is written, so order matters when finishing a programmatic-access Docker Compose install of Claude Platform MCP tunnels (research preview). With `docker compose run --rm setup` complete, export the domain from `data/tunnel-domain`, then create `config/mcp-proxy.yaml`, which contains this line:

```yaml
tunnel_domain: ${TUNNEL_DOMAIN}
```

Afterward, export `TUNNEL_TOKEN` from `data/tunnel-token` and launch the containers with `docker compose up -d`. The variable that must be set before the config is written is `TUNNEL_DOMAIN`.